**New spans after upgrading the Anthropic Go SDK**

A Go app that registers a global OpenTelemetry tracer provider may show extra spans in its exported traces after an upgrade of anthropic-sdk-go, and its requests may carry trace context headers supplied by the global propagator. The SDK itself creates those spans, using the provider that the app registered, and they travel alongside the app's other traces. The cause is the native OpenTelemetry tracing support that version 1.81.0 introduced on 2026-10-14.